When ordinary prompt engineering and guardrails are not enough for complex ticket routing with Claude, the kind of difficulty points to the remedy. Too many intent categories (20 or more) call for a taxonomic hierarchy of classifiers. Requests that vary too much to cover with the examples in one prompt call for similarity search over a vector database. Predictable errors on implicit, emotional or multi-issue tickets call for accounting specifically for expected edge cases.